Labeling project rows with names takes one of two calls, and a dashboard has to pick by reading the start of each ID. This matters because the beta Usage and Cost Analytics API on Claude Platform can show a project that was upgraded under both ID styles. Get Chat Project Usage can supply names for `claude_proj_` IDs and is the wrong call for `chan_` IDs. Those need Get Project Usage, although some of them might not be matchable to a name.